**Q: I've done accounts payable for years. My guess is that ap-processor in Anthropic's small-business plugin only catches overbilling. Is that the extent of it?**

It covers more than that. The skill names six exception types, or kinds of problem, for vendor bills:

1. Price above PO (purchase order)
2. Billed more than received
3. Received but never billed
4. Billed, never received
5. Duplicate
6. Unreadable field

The third type runs in the opposite direction from overbilling, since goods arrived and no matching bill exists. The sixth concerns the document itself, such as a photographed invoice whose total cannot be read because of glare. The skill supplies a sample wording for each of the six types.